A solo trademark lawyer is in a hurry. The infringer looks like a one-person web shop, and he wants the demand letter now without researching who runs it. The cease-desist skill in Anthropic's claude-for-legal ip-legal plugin won't let that research be skipped.

Step 5.5 of its send mode makes counterparty diligence, a background check on the recipient, a required precondition for every cease-and-desist letter (C&D). It is not conditional on whether the counterparty looks big. The skill's reason is that every C&D assertion carries declaratory-judgment (DJ), fee-shifting and bad-faith exposure calibrated to who the recipient is. After he runs `/ip-legal:cease-desist --send`, the skill has Claude run the diligence and present the results. It does not draft the letter until he has seen them and confirmed that he still wants to proceed.